**I've shipped plenty of embeds, and when a Zoom Meeting SDK web join times out I assume the company network is blocking something. Fair assumption?**

It's a fair first suspect, though not the only one. The Zoom plugin for Claude names three common root causes of join timeout and browser restriction errors in its Meeting SDK web reference. Network blocks come first: organization policy blocks WebSocket traffic, media traffic or Zoom domains. The second cause is CSP (Content Security Policy) or proxy rewriting that breaks SDK resources. The third is mixed content or non-HTTPS pages in development environments. A timeout seen in a development setup may therefore come from how the page is served and not from an organization's policy.